A beekeeping co-op's advice agent was saved with `arxiv.org` among its approved search sites, but starting a session returns a 400 error. It runs in a cloud environment with `limited` networking, whose host list names only `docs.example.com`.

Claude Managed Agents (beta header `managed-agents-2026-04-01`) compares two lists in that kind of environment: the environment's `allowed_hosts` and the `allowed_domains` of each enabled web tool, `web_search` or `web_fetch`. Session creation fails with a 400 when a tool entry is not within `allowed_hosts`. A session update that adds such an entry is rejected the same way.

Here `arxiv.org` is the uncovered entry, and two fixes exist. Add the host to the environment's `allowed_hosts` if the agent needs it, or remove it from `allowed_domains` if it does not. Note that an `allowed_hosts` entry matches one exact host unless it starts with `*.`.